Missing traces, empty APM data or HTTP mocks that no longer intercept Claude API calls, all without an error, point to one cause after an upgrade to `anthropic` Python SDK 1.x. The SDK's requests now travel through `httpx2`, the maintained `httpx` fork, while the tooling still patches `httpx`. Affected tools include `respx`, `pytest-httpx`, `vcrpy`, Sentry's `httpx` integration and OpenTelemetry's `HTTPXClientInstrumentor`. Making `httpx` resolve to the fork before any of them or `httpx` gets imported brings them back, and `httpx2.alias_httpx()` does that.

```python
import httpx2

httpx2.alias_httpx()
```